# Side by side: stopping sandboxes on Kubernetes and on Docker Compose

Before the database backup in an upgrade of self-hosted Claude Managed Agents, running work has to stop. The two deployment types share the drain and differ around it.

## Guarding against the surroundings

On Kubernetes, the hazard is a tool such as Argo CD, whose automated sync can revert changes and restart stopped components. Disable it, and re-enable it only when everything runs again and the tool's source matches the deployed state.

On Compose, the hazard is the shell. Run `unset ANTHROPIC_BASE_URL ANTHROPIC_API_KEY ANTHROPIC_AUTH_TOKEN`, or the server receives those values and makes model calls with them. Stacks with extra files list all of them in `COMPOSE_FILE`, counting `docker-compose.yml` and any `docker-compose.override.yml`. A custom project name goes in `COMPOSE_PROJECT_NAME`.

## The shared drain

Halt client messages, then poll `ant beta:sessions list --status running` from a second terminal that points to your server until nothing is running. Interrupt the agent if a session doesn't finish. For workers outside the sandbox chart or the stack, stop each session gracefully through your server rather than `api.anthropic.com`, and wait until no work item is `stopping`.

## Ending the sandboxes

Kubernetes stops the dispatcher, which manages sandboxes, and then the pods, once per environment namespace:

```bash
kubectl -n cma scale deployment cma-dispatcher --replicas=0
kubectl -n cma wait --for=delete pod -l anthropic.com/role=dispatcher \
  --field-selector=status.phase=Running --timeout=2m
kubectl -n cma delete pod -l anthropic.com/role=sandbox
```

Compose first waits 1 minute beyond the old `.env` value of `CMA_SANDBOX_MAX_IDLE` (a 2-minute wait by default), so idle sandboxes save their memory store files. Then, in the old Compose directory:

```bash
docker compose stop sandbox
```

Add `cma-egress` when the egress gateway is in use. Kubernetes then stops its servers, while Compose leaves the rest running because the backup uses its database.